**Design note: organization controls on sharing Claude artifacts externally**

On Claude Team and Enterprise plans, an owner decides whether users can share artifacts outside the organization. Link sharing and email invitations are governed by different settings, and their defaults differ.

**External sharing.** On a Team plan this setting starts off. The exception is a Team created by upgrading a Pro, Max, or Ultra account in place.

**Email invitations outside your organization.** This setting lives in Organization settings > Artifacts and must be on before users can invite outsiders by email, a beta feature. It is on by default for Team and off by default for Enterprise. A new Team therefore usually permits named invitations while External sharing is still off.

**Email invitations within your parent organization.** Enterprise plans have this narrower alternative, also in beta, for a company with more than one organization under the same parent organization. Once an Owner turns it on, users can invite colleagues in the other organizations even while outside invitations are off. The inviter types the colleague's full work address, since these colleagues aren't suggested during typing, and the address has to be at a domain the company has verified. When this setting alone allows invitations, the Invite option is labeled "Within your parent organization" for such an address, and all other addresses are refused.

**Who can invite once invitations are allowed.** The artifact's owner can. On Team and Enterprise, so can anyone able to edit the artifact, including editors who were themselves invited from outside the organization. The artifact's owner receives a notification whenever someone else invites a person or changes an invited person's access.